The Claude Enterprise Analytics API reports the Claude Code activity of claude.ai users in Claude Enterprise organizations. It authenticates with an Analytics API key instead of an Admin API key. This makes it distinct from the Claude Code Analytics API (`/v1/organizations/usage_report/claude_code`), which is part of the Admin API and takes Admin API credentials.